**Deployment checklist: running a C# Claude application on a cloud platform**

Work through this list before releasing a .NET application that reaches Claude through a cloud platform with the Anthropic C# SDK.

**1. Reference the package for the target platform.** Platform support ships separately, one package per platform:

| Platform | Package |
| --- | --- |
| Microsoft Foundry | `Anthropic.Foundry` |
| Claude Platform on AWS | `Anthropic.Aws` |
| Amazon Bedrock | `Anthropic.Bedrock` |
| Claude Models on Google Cloud (Anthropic managed) | `Anthropic.GoogleCloud` |
| Claude Models on Google Cloud (Google managed) | `Anthropic.Vertex` |

Read the two Google Cloud rows closely, since the package depends on who manages the offering.

**2. Record which clients are in beta.** Two are: `AnthropicAwsClient` for Claude Platform on AWS, and `AnthropicGoogleCloudClient` for the Anthropic-managed Google Cloud offering.

**3. Supply the workspace ID on those two clients.** Each can take it from code or from the environment.

- With `AnthropicAwsClient`, the `WorkspaceId` property is set on the client itself. The environment alternative is `ANTHROPIC_AWS_WORKSPACE_ID`.
- With `AnthropicGoogleCloudClient`, `WorkspaceId` belongs to an optional `GoogleCloudClientOptions` value. The environment alternative is `ANTHROPIC_GOOGLE_CLOUD_WORKSPACE_ID`.

The two variable names differ, so a deployment template copied from one cloud to the other needs its variable renamed.

**4. Decide how a Foundry deployment gets its credentials.** `AnthropicFoundryClient` works with `DefaultAnthropicFoundryCredentials.FromEnv()`, or with credentials that you provide explicitly. Confirm which of the two the application uses and that the target environment is prepared for it.